**I've debugged brokered sign-ins on Windows with Event Viewer plenty of times. What's the Mac equivalent when Claude Desktop on 3P fails its Microsoft Entra sign-in?**

Use the macOS unified log. On a Mac, the OS identity broker (the native Microsoft sign-in component that issues the Entra token) is provided by the Intune Company Portal app together with the Microsoft Enterprise SSO plug-in, and Company Portal writes its diagnostics to the unified log. Run this in Terminal:

```bash
log show --predicate 'subsystem == "com.microsoft.CompanyPortalMac"' --last 1h
```

The predicate limits the output to the `com.microsoft.CompanyPortalMac` subsystem, and `--last 1h` covers the past hour. These entries live outside Claude Desktop, separate from the app's own log.